Engineers working in SolidWorks, Creo, NX or Inventor cannot use the CAD variant generation skill in Anthropic's Claude for Manufacturing plugin, since by the skill's own account no connector currently reaches those tools. Desktop Autodesk Fusion is the only backend; neither a cloud route nor a fallback exists. To let a future connector be added without redesigning anything, the skill, named design-space-explore, retains a CAD-adapter layer around its single backend.